# Code review: two ways to write a margin formula

The datapack-builder skill, part of the investment-banking plugin in Anthropic's financial-services GitHub repository, has Claude build Excel data packs in which all subtotals and totals are formulas and calculated values are not hardcoded. The cash flow links to both the income statement and the balance sheet, the balance sheet links to the income statement where appropriate, and cross-tab references serve as validation. The Python that writes such formulas has to point at the right rows.

**Rejected: offsets and magic numbers**

```python
formula = f"=B{row-15}/B{row-19}"
formula = f"=B{current_row-10}*C{current_row-20}"
```

A reader cannot tell which line item `row-15` or `row-19` refers to. The skill gives three reasons for rejecting this style: it breaks silently when a row is added or removed, its correctness is impossible to verify from the code, and it creates "debugging nightmares" in the delivered Excel file.

**Accepted: stored row numbers**

```python
revenue_row = row
write_data_row(ws, row, "Revenue", revenue_values)
row += 1

ebitda_row = row
write_data_row(ws, row, "EBITDA", ebitda_values)
row += 1

margin_row = row
for col in year_columns:
    cell = ws.cell(row=margin_row, column=col)
    cell.value = f"={get_column_letter(col)}{ebitda_row}/{get_column_letter(col)}{revenue_row}"
```

Each row number is saved at the moment its data is written, so the formula names what it divides: EBITDA by revenue, for every year column. For complex models the skill recommends a `row_refs` dictionary that maps line item names to row numbers.

Formulas also figure in the integrity check that ends the skill's normalization phase, where they confirm that subtotals sum correctly. That check further verifies that the balance sheet balances and that cash flow ties to balance sheet changes, compares numbers across tabs, and flags discrepancies for investigation.